SEP-3415, the Events extension for the Model Context Protocol (MCP, created 2026-10-05), leaves two features out of this revision. Cross-server event routing, where one server's events trigger another server's tools, has no mechanism in the extension and is treated as an application and orchestration concern. Event-bound prompts, which are prompt templates designed to be instantiated when a specific event fires, are deferred to a future version.